**Why would eval cases improve on a second run when I picked them for scoring badly? A colleague warned me about this for our Claude API prompt tuning and I don't follow.**

Your colleague means regression to the mean. Selecting on low baseline scores partly selects for bad luck on that run, so those cases score better on a re-run by chance alone. If they form your train slice, the rebound looks like progress from your prompt edits. The symptom is a healthy gain on train while the held-out set stays flat. Avoid it by drawing the train/test split at random, stratified by `tags[0]` (the first tag on each case), and never by baseline score.